**Egress proxy rule for changing workspace limits**

*Our proxy allows Anthropic API traffic by method and path. What must I allow so automation can change a Claude workspace's rate limits?*

Allow this route, which belongs to the Rate Limits API (part of the Admin API):

```
POST /v1/organizations/workspaces/{workspace_id}/rate_limits/{rate_limit_id}
```

Both placeholders vary, so match them as wildcards. One call addresses exactly one workspace and one rate limit group, a set of limits such as the group shared by Claude Opus 5.5 and Claude Opus 5.6. Changing two groups across three workspaces therefore takes six calls. The request needs Admin API credentials; a key scoped to a single workspace doesn't work.

Check your platform first: on Claude Platform on AWS, setting workspace rate limits isn't available at all.